The `anthropic-beta: skills-2025-10-02` header is no longer required, because the Claude Skills API has left beta. That API creates and manages Agent Skills, which are folders of instructions, scripts and resources for Claude. A request that still carries the header succeeds and gets the beta response shapes, with fields such as `display_title`. A request without it gets the current shapes, where that field is `display_name`. Moving off the header is optional. When you do migrate in Python, call `client.skills` instead of `client.beta.skills`, since earlier SDK releases send the header from the beta namespace even when you pass no beta names.